Popups Design & Copy - Automations.app is a Claude marketplace plugin that designs five named types of popup: lead capture, newsletter, discount, exit-intent and spin-the-wheel. Its listing says the plugin is meant for creators, agencies, ecommerce, SaaS and any industry, so the audience it claims is not limited to one kind of business.